**Which Managed Agents environments restrict the web tools by host?**

Of the environment setups in Claude Managed Agents, `unrestricted` networking and self-hosted environments place no limit on `web_search` and `web_fetch`. A cloud environment with `limited` networking does, and has done so since October 7, 2026. Turning on `allow_mcp_servers` or `allow_package_managers` there gives the web tools nothing extra. The setting that decides what they reach is `allowed_hosts`. Weigh each addition, because a host listed for the sake of a search or a fetch becomes reachable from the sandbox as well.